A file picker built on the Claude Files API can end up offering files whose content is already gone. For up to 30 days after expiring, a file still appears in lists and still returns metadata from `GET /v1/files/{file_id}`. Hide those entries by checking whether each file's `expires_at` is earlier than now. If you'd prefer the record to disappear without waiting out the window, `DELETE /v1/files/{file_id}` drops an expired file's metadata right away.